# Briefing: Updating, Archiving and Deleting in the Claude API's Organization Endpoints

Several resources under `/v1/organizations` in the Claude API follow a shared pattern: `GET` on an individual resource's path retrieves it, and `POST` on that path updates it.

## Read with GET, update with POST

| Resource | Path |
|---|---|
| Service account | `/v1/organizations/service_accounts/{service_account_id}` |
| Workspace | `/v1/organizations/workspaces/{workspace_id}` |
| Workspace member | `/v1/organizations/workspaces/{workspace_id}/members/{user_id}` |
| Service account workspace member | `/v1/organizations/workspaces/{workspace_id}/service_accounts/{service_account_id}` |

Members of the organization are also updated with `POST`. Update User, at `POST /v1/organizations/users/{user_id}`, updates a member's organization role.

## Resources that are archived

Service accounts and workspaces each have an archive endpoint, which is a `POST` to a path ending in `/archive`:

```
POST /v1/organizations/service_accounts/{service_account_id}/archive
POST /v1/organizations/workspaces/{workspace_id}/archive
```

## Members taken out with DELETE

Two endpoints that end in `{user_id}` respond to `DELETE`:

```
DELETE /v1/organizations/users/{user_id}
DELETE /v1/organizations/workspaces/{workspace_id}/members/{user_id}
```

The first is Remove User, which removes a member from the organization. The second is Delete Workspace Member.

## Credential warning

Retrieving, updating or archiving a service account needs an OAuth access token with the `org:admin` scope. So does retrieving or updating a service account workspace member. The token comes from `ant auth login --scope org:admin` or from a workload identity federation rule, and Admin API keys are not accepted for these requests.